# Decision Guide: Which Parts of a Federation Rule Can an Update Change?

A federation rule in the Claude API binds an external OIDC identity to Anthropic and mints OAuth access tokens for a target. The beta Update Federation Rule endpoint (`POST /v1/organizations/federation_rules/{federation_rule_id}`, `org:admin` OAuth token required, Admin API keys not accepted) returns the rule object, but not every field in it is editable.

**You want a different issuer.** An update cannot do this. The returned rule shows `issuer_id` and `issuer_name`, and `issuer_id` is immutable.

**You want tokens minted for another service account.** Update `target`, which is replaced as a whole object. The service account must exist in your organization, or the call returns 400. The response then shows `target` with `type` equal to `"service_account"`, a `service_account_name`, and a `service_account_id` such as `svac_01SDCCSbTxrXDpWc1phhtcfK`.

**You want new labels.** Update `name`, a slug such as `prod-deploy-pipeline`, or `description` (up to 2000 characters; `null` clears it). Both come back in the response.

**You want different token settings.** Update `token_lifetime_seconds`, a number from 60 to 86400, or `oauth_scope`. With an OAuth token you can set `workspace:developer` or `workspace:inference`; other scopes, such as `org:admin`, may need a Console session.

**You want to extract named values from claims.** The response contains an `attributes` map of names to strings, but the feature is not yet supported. An update with any non-empty `attributes` value is rejected with 400, while `null` clears it.

**The rule is archived.** Updates return 400, so create a new rule.